Amazon Bedrock has two model IDs for Claude Sonnet 5, one for each of its listed access paths:

| Platform | Model ID |
| :---- | :---- |
| Amazon Bedrock | `anthropic.claude-sonnet-5` |
| Amazon Bedrock (bedrock-runtime) | `global.anthropic.claude-sonnet-5` |

The bedrock-runtime ID is the first one with `global.` added at the front. Both differ from `claude-sonnet-5`, the unprefixed ID that the Claude API uses for the same model.